Ravi, a development director, wants Claude to tell him which lapsed donors to call first. He hesitates, wondering whether Claude can roam through everything his nonprofit stores online.

On Team and Enterprise plans, Claude works with what staff give it. That means text they type or paste, files they upload (spreadsheets, PDFs, documents) and, if the organization turns connectors on, what it can read from tools like Google Drive or Microsoft 365. Connectors are the links between Claude and such tools. Claude can't reach anything that hasn't been connected, and with connectors on, it pulls in only what's relevant to the question someone asks. For his task, Ravi can simply upload last year's gift spreadsheet and ask his question; no connector is required.